Model entries are added to the settings of a self-hosted Claude Managed Agents server, and one use for them is bypassing the provider's model list. Under the `anthropic` or `bedrock` value of `inference.provider`, the server normally reads that list to find a model newer than its release. If it can't, adding a model entry makes the model usable anyway. Give the entry an `effort_default`, and restart your servers after the change.